**Comparison: campaign tools and lead tools in the lemlist plugin for Claude**

The lemlist plugin appears in the Claude marketplace on claude.com, where its tagline reads "AI agents find signals, enrich leads, enable outreach" and an "Add to Claude" option is provided. Among the tools that the listing names, two groups of three can be told apart by their names: one concerns campaigns and the other concerns leads.

| Group | Tools named in the listing |
|---|---|
| Campaign-related | `create_campaign_with_sequence`, `get_campaign_details`, `get_campaign_sequences` |
| Lead-related | `lemleads_search`, `get_lemleads_filters`, `push_leads_to_contacts` |

**Campaign group.** Every name in this group includes the word "campaign". One of them, `create_campaign_with_sequence`, starts with the verb "create". The other two, `get_campaign_details` and `get_campaign_sequences`, start with "get". The word "sequence" turns up in two of the three names, once in the singular and once in the plural.

**Lead group.** Two of the lead-related tools use the term "lemleads": `lemleads_search` and `get_lemleads_filters`. The third, `push_leads_to_contacts`, uses the plain word "leads" and is the only one of these six names to mention contacts.

**Naming pattern.** The campaign tools all put the verb first, and two of the lead tools do the same. The exception is `lemleads_search`, where "lemleads" comes first and "search" comes last.